**Why Claude keeps being prompted after a submodule commit**

Suppose a submodule moved to a new commit during a session on a self-hosted runner, and Claude is asked to commit even though `.gitmodules` sets `ignore = all` for that submodule. The prompting continues until the parent repository records the new submodule commit. This behavior comes from the reference Stop hook for Claude Code self-hosted environments (public beta, Team and Enterprise plans), a script named `stop-hook-nudge.sh`. Its submodule check concerns the commit that each submodule is on, not the submodule's file contents.